"Why are the finish time and the download link empty?" asks Hana, who maintains a recipe website. Her Python code submits a bulk tagging job to Claude, immediately subtracts the start time from the end time, and crashes on a `None` value.

Nothing is broken. Hana is using the Message Batches API, which runs requests asynchronously, and her batch is still working. In the Claude Cookbook's tutorial of October 8, 2024, a batch's `ended_at` and `results_url` are both `None` while `processing_status` is `'in_progress'`. Once the status becomes `'ended'`, `ended_at` holds a timestamp and `results_url` holds an address. The fix is to check the status before touching either field. The tutorial's calls use the Python SDK's beta namespace.

```python
import anthropic

client = anthropic.Anthropic()
batch = client.beta.messages.batches.retrieve(batch_id)
if batch.processing_status == "ended":
    print(batch.ended_at - batch.created_at)
    print(batch.results_url)
```